**Reading the `thinking.type.enabled` error message**

```text
"thinking.type.enabled" is not supported for this model. Use "thinking.type.adaptive" and "output_config.effort" to control thinking behavior.
```

When Claude Opus 5.6 sends back this 400 error, the Messages API request contained a thinking budget in the form `thinking: {"type": "enabled", "budget_tokens": N}`. Look for it in code written for Claude Opus 4.6, 4.5 or 4.1, which may set one. The message names the fix itself: switch the type to `"adaptive"` and control thinking with an effort level in `output_config`.